Priya tests an online checkout with a browser agent built on the Claude Messages API. The order button seems to do nothing, and she wants to know which requests the page actually sent.

The browser toolset's `read_network` tool, whose input type is `BrowserReadNetworkInput`, gives her that list. Each entry takes one line and shows the request's method, URL, status, MIME type and timing. The tool returns only requests recorded since the driver attached to the tab and since the last read, so a later call picks up where the previous read stopped.

One caution applies to her case. If the checkout tab was already open before the driver attached, an empty result does not prove that the page sent nothing. For a tab that predates the attach, silence from `read_network` does not mean there was no traffic.